An engineer at a weather-data startup upgrades the containers that connect claude.ai to the forecast MCP server. The images pulled without complaint, so he figures Docker must have confirmed that they came from Anthropic.

Docker made no such check. For MCP tunnels in Claude Enterprise, Anthropic's release workflow signs three artifacts: the Helm chart, the `tunnel-gateway` image (the proxy), and the `tunnel-client` image. Helm, Argo CD, and Docker don't check these signatures, so a successful pull or deploy says nothing about them.

He has to check the signatures himself, with cosign 3 or later, using `cosign verify` for signatures and `cosign verify-attestation --type slsaprovenance1` for provenance. This check comes before each install and before each upgrade, so passing it at the first installation doesn't cover today's release.